Maintainers of an open-source charting library added a bot that writes patches with Claude Fable 5, and they gave it no guidance on style. Its pull request descriptions arrive full of headings, its comments announce what the following line does, and its replies discuss approaches it never takes.

These are known tendencies. Without steering, Claude Fable 5 can elaborate beyond what a task needs, especially at higher settings of effort, the control that balances intelligence, latency, and cost. Typical forms are surveying options it won't pursue, explaining root causes at length, producing heavily structured PR descriptions, and writing comments that narrate the next line.

The maintainers need no separate rule for each habit. With Claude Fable 5, one short brevity instruction works as well as listing them all, for example a prompt that opens with "Lead with the outcome" and asks for selectivity about which details to include.